The values `"metadata_only"` and `{"type": "all"}` both appear in the example reply of the Claude API's beta Retrieve a Telemetry Destination endpoint, which reads an OpenTelemetry export target. `"metadata_only"` is a `content_mode` value inside the top-level `traces` object, next to `enabled`, `endpoint_url` and `max_content_bytes`. `{"type": "all"}` describes which workspaces the destination covers and is the value of the `workspaces` object.